Koko is a nonprofit that builds free, anonymous mental health tools. It provides the safety plan tool that appears among Claude's crisis resources. A safety plan is a short personal guide that someone can turn to when things feel hard. Koko is not part of Anthropic, so it cannot address questions about Claude, accounts, technical issues or billing.